While building an inventory spreadsheet of access groups, an IT coordinator at a design agency plans to use each group's label as the key column. Then she wonders whether two groups could carry the same label and collide.

They could. In the Anthropic Terraform provider (`anthropics/anthropic`, public beta), the `anthropic_rbac_group` data source reads an RBAC (role-based access control) Group and returns both `name` and `id` as read-only Strings. The `name` attribute is the name of the group, and the schema describes it as "Not uniqueness-enforced." A name alone therefore cannot be trusted to single out one group. The `id` attribute is the ID of the RBAC Group, and the data source itself looks a group up by ID, through its required `rbac_group_id` argument.

The coordinator keys her spreadsheet on `id` and keeps `name` in a second column for colleagues to read.